The owner of a small veterinary-clinic software shop already runs a few jobs in Claude Managed Agents. She now wants Claude to look at a screen and click through an old Windows appointment program, and she searches for a way to switch that on in her existing agent.

Screen, mouse and keyboard control comes from the computer use tool, and that tool is not available in Claude Managed Agents. She reaches it through the Messages API instead, sending requests to `/v1/messages` with the `computer` toolset or tool. With a model that supports the toolset, such as Claude Sonnet 5.5, one entry in `tools` declares it:

```json
{"type": "computer_toolset_20260801"}
```

Claude then returns `tool_use` blocks whose `name` is a member such as `screenshot` or `left_click` and which carry `"toolset_name": "computer"`. Her own application runs every call in an environment she controls.